For a Zoom General App to work with live meeting data over Realtime Media Streams (RTMS), it has to carry four scopes, each named after a kind of meeting data. Audio corresponds to `meeting:read:meeting_audio`, video to `meeting:read:meeting_video`, the transcript to `meeting:read:meeting_transcript`, and chat to `meeting:read:meeting_chat`. This list appears in the app setup steps of `zoom-rtms`, a reference skill in the partner-built Zoom plugin in the anthropics/knowledge-work-plugins repository.